**One case, three documents: the `status` skill in the legal-clinic plugin**

Law school clinics are places where students, supervised by clinical professors, provide free legal services to people who cannot afford representation. The legal-clinic plugin in Anthropic's GitHub repository anthropics/claude-for-legal includes a skill named `status`, and the skill explains its own purpose this way: clinics generate enormous numbers of status updates, addressed to clients, professors, co-counsel and courts, and the same case with the same facts needs a completely different document for each reader.

The skill turns one set of case notes into a summary for a chosen audience. A client receives plain language, the supervising professor receives an internal report, and a court receives a formal document in caption format per local rules. The facts stay fixed across the three; the framing and the depth change.

A student uses it when a client needs an update, the professor needs a briefing, or a court status report has to be prepared. The audience is given as an argument:

```
/legal-clinic:status client
/legal-clinic:status internal
/legal-clinic:status court
```

Whichever audience is named, the instructions give Claude the same order of work. First it loads `~/.claude/plugins/config/claude-for-legal/legal-clinic/CLAUDE.md`, the plugin's configuration file, to learn the clinic's supervision style, its plain-language standards and its jurisdiction. Next it reads the case notes for the facts. It then generates the summary for the audience requested. The last step is supervision routing, which decides per audience whether the draft is flagged; client-facing and court-ready drafts usually are.